A developer who needs the methods and paths of the Zoom Marketplace API, whose base URL is `https://api.zoom.us/v2`, can trace them to the OpenAPI document that Zoom's API Hub publishes at https://developers.zoom.us/api-hub/marketplace/methods/endpoints.json. An inventory mirroring that official document ships with the Zoom plugin for Claude, found under `partner-built` in the anthropics/knowledge-work-plugins repository on GitHub. Its full path there is `partner-built/zoom-plugin/skills/rest-api/references/marketplace-apps.md`.